A strategy consultant has three industry reports that disagree about the size of a market. He is tempted to take the best-known firm's number and label it the overall view.

The Content Mapping Reference in the pitch-deck skill of Anthropic's Pitch Agent plugin (repository anthropics/financial-services) rules that out for market sizing/TAM (total addressable market) slides. Because multiple sources may give different estimates, each one is mapped to its own table row. When several sources are shown, the table also includes a consensus/summary row. That consensus has to be calculated from the individual sources, and one of the reference's verification questions asks whether it was "calculated correctly (not just copied from one source)". His table would hold three report rows plus one calculated summary row.